The Python SDK pre-warm call for Claude API prompt caching is an ordinary `client.messages.create` request with `max_tokens=0`, a `cache_control` marker on the system block and a placeholder user message. This version targets `claude-opus-5-6`. Its `thinking` and `effort` values are examples only; replace them with whatever the real traffic sends.

```python
client.messages.create(
    model="claude-opus-5-6",
    max_tokens=0,
    thinking={"type": "adaptive"},
    output_config={"effort": "high"},
    system=[{
        "type": "text",
        "text": SYSTEM_PROMPT,
        "cache_control": {"type": "ephemeral"},
    }],
    messages=[{"role": "user", "content": "warmup"}],
)
```